A team that runs Claude through AWS or Google Cloud, rather than the Claude API, can still manage its resources with the Anthropic Terraform provider. Two of the options are on AWS, so the product name matters. Claude Platform on AWS uses the value `"aws"`, while Claude Managed Agents on Amazon Bedrock uses `"bedrock"`. Claude Models on Google Cloud (Anthropic managed) uses `"google_cloud"`. The chosen value is assigned to the provider block's `platform` argument, next to the other arguments that platform requires.

```hcl
provider "anthropic" {
  platform       = "bedrock"
  aws_region     = "us-east-1"
  aws_account_id = "123456789012"
}
```